**Approver names, memory blocks and handed-off records**

Whose name goes on an approval is something Claude is told to ask, and not to lift from the account. Memory blocks have a set destination too, namely wherever the plant's memory lives. As for a record being passed on to another skill, the reader should get a summary while the record itself is saved, with no raw YAML pasted in. The shared file `../../shared/replies.md` governs all three points, and the skill that invokes them is breakdown-to-next-report in the Claude for Manufacturing plugin.